**Q: Google Cloud, Anthropic managed: URL and auth for reading a telemetry destination?**

**A:** Send the request to `claude.googleapis.com`, with your Google Cloud project in the path, and use an access token from `gcloud` as the bearer token:

```bash
curl https://claude.googleapis.com/v1/projects/$ANTHROPIC_GOOGLE_CLOUD_PROJECT/locations/global/claudeOrganization/invoke/v1/organizations/telemetry_destinations/$DESTINATION_ID \
    -H 'anthropic-version: 2026-10-21' \
    -H "Authorization: Bearer $(gcloud auth application-default print-access-token)"
```

This is the Claude API's Retrieve a Telemetry Destination operation as called on Google Cloud (Anthropic managed). The usual `/v1/organizations/telemetry_destinations/{destination_id}` path follows a prefix that names the project and continues with `locations/global/claudeOrganization/invoke`. Set `DESTINATION_ID` to the `tdst_...` ID of the OpenTelemetry destination whose configuration, state, and latest delivery results you want to read.